"Claude Code: Advanced" is a 90-minute Anthropic workshop conducted in a real codebase from start to finish. Anthropic states that participants work in that codebase the whole time. It also says that they leave the session with configurations they can commit to their own repositories that same afternoon. Anthropic's Claude Code specialists lead the session.